In a stadium's scoreboard-caption system, the Java code obtains the Claude API key itself at startup. The address of the API, however, is something the venue's technicians supply through an environment variable. The developer has been calling `System.getenv` by hand to glue the two together.

The Anthropic Java SDK can mix both styles in one chain. Besides the static `AnthropicOkHttpClient.fromEnv()`, there is a `fromEnv()` method on the client builder. It loads configuration from system properties or environment variables, and further builder calls can follow it:

```java
import com.anthropic.client.AnthropicClient;
import com.anthropic.client.okhttp.AnthropicOkHttpClient;

AnthropicClient client = AnthropicOkHttpClient.builder()
    .fromEnv()
    .apiKey("my-anthropic-api-key")
    .build();
```

Here `.fromEnv()` picks up values such as `ANTHROPIC_BASE_URL` or the `anthropic.baseUrl` property, and `.apiKey(...)` sets the key in code. The developer replaces the placeholder string with the key obtained at startup and deletes the manual lookup.